`client.beta.organization.claude_tag.bundles.plugins.update` in the Anthropic Python SDK adds or removes plugins on a Claude Tag Bundle, which loads them into Claude's Slack sessions. Pass the `capp_` Bundle ID and a complete `plugin_ids` list taken from a fresh read, with an ID added or omitted. The response contains the new list. It is part of the beta Claude Tag API for Claude Enterprise organizations.

```python
client = anthropic.Anthropic()

result = client.beta.organization.claude_tag.bundles.plugins.update(
    "capp_011CZkZjLP1cWxj5EtMmdgbq",
    plugin_ids=["plugin_01Hq3vX8kZcN2mB7pR4tY9wL", "plugin_01Mr2wP7sU3aJ8vX5cY6nS9t"],
)

for plugin_id in result.plugin_ids:
    print(plugin_id)
```